**I typed three testers' emails into my Linked billing app and clicked Add. Am I done?**

Not until you click **Save changes**, which is the last step. The full sequence in the Claude Console for a Linked billing app (beta) is:

1. Go to the OAuth apps page and open the app.
2. Select the **Settings** tab and look under **Who can link** for the **Test users** list.
3. Type the email address of a test user's Claude account and click **Add**. Do this once per person.
4. Click **Save changes**.

You need the Admin role in your organization for this. Use the address each person's Claude account is registered under, because it has to match exactly apart from letter case.